**Last time I checked, server-side compaction seemed like an Opus and Sonnet feature. Can Haiku, Fable or Mythos models do it?**

They can. Threshold compaction, where the Messages API summarizes older context automatically once input tokens reach a threshold, covers these models in addition to the supported Opus and Sonnet ones:

- Haiku: `claude-haiku-4-5-20251001` and `claude-haiku-5-5`
- Fable: `claude-fable-5`, `claude-fable-5-1` and `claude-fable-5-2`
- Mythos: `claude-mythos-preview`, `claude-mythos-5`, `claude-mythos-5-1` and `claude-mythos-5-2`

The feature is in beta. To use it with any of them, send the `compact-2026-01-12` beta header and add `{"type": "compact_20260112"}` to `context_management.edits`. Without a custom trigger, compaction starts at 150,000 input tokens.